**Q: I saw `unsubscribe.ts` in the email agent demo's subscription example. What does it do, and what else is in there?**

Its described job is to mark a subscription as cancelled. It belongs to the Subscription Manager example in the UI State and Components Specification for the email agent demo in anthropics/claude-agent-sdk-demos, which is a design spec rather than a record of shipped behavior. The example tracks recurring subscriptions and costs under the state ID `subscription_manager`, starting from:

```typescript
{ subscriptions: [], totalMonthly: 0, totalYearly: 0 }
```

The two other actions are `update-subscription-cost.ts`, which updates a cost, and `add-subscription.ts`, which adds a subscription manually. One listener, `billing-email-listener.ts`, detects billing emails.